**`medium` effort and staying within scope**

`medium` is the Claude Sonnet 5 effort level suited to cost-sensitive use cases that need to cut token usage and can accept less intelligence in exchange. Claude Sonnet 5 respects effort levels strictly, especially at the low end of the scale. As a result, at both `medium` and `low` it limits its work to what was asked and does not go beyond the request, which benefits latency and cost.